On a shared lab workstation with a slow network link, a research technician wants to control how many files transfer at once and how long a transfer may run before it gives up.

The `sra_geo_fetch.py download` command in the nextflow-development skill of Anthropic's bio-research plugin fetches a GEO study's FASTQ sequencing files, and it has five options:

- `-o, --output` sets the output directory and is required.
- `-i, --interactive` lets him choose a sample group interactively.
- `-s, --subset` filters by data type, such as "RNA-Seq:PAIRED".
- `-p, --parallel` sets the number of parallel downloads, and the default is 4.
- `-t, --timeout` sets the download timeout in seconds, and the default is 600.

The last two answer his question. A command that names only the study and the directory runs 4 downloads in parallel with a 600-second timeout:

```bash
python scripts/sra_geo_fetch.py download GSE110004 -o ./fastq
```